Two separate client objects are involved when PHP code hands a CSV to a Claude Managed Agents session. Session creation, including the mount, belongs to `$client->beta->sessions`. The upload that must precede it belongs elsewhere and yields the ID the mount refers to. For that step, import `Anthropic\Core\FileParam`, open the file for reading, state its content type, and keep `$file->id` from the response. The object that performs it is `$client->files`:

```php
use Anthropic\Core\FileParam;

$handle = fopen('data.csv', 'r');
$file = $client->files->upload(
    file: FileParam::fromResource($handle, contentType: 'text/csv'),
);
$fileId = $file->id;
```